**Q: I send nearly the same long prompt to the Claude API over and over. Is there any way to avoid paying full price and waiting for it to be processed each time?**

Yes, the feature you want is prompt caching. It lets the Claude API resume from a specific prefix of your prompt, meaning the opening stretch that an earlier request already processed. When a later request begins with that same prefix, the cached version is used in place of processing those tokens from scratch. For repetitive tasks, or prompts built around consistent elements such as a fixed set of instructions, this significantly reduces both processing time and cost. In the Messages API you opt in by adding a `cache_control` field to the request.